**My manager wants a working Claude API demo by this afternoon. Can you lay out the steps in order so I don't wander off?**

There are three stages. First, sign up for a Claude Console account at https://platform.claude.com/, or sign in if you already have one. Second, choose how you will authenticate: either sign in with `ant`, the command-line tool for Claude Platform, or create an API key. For work on your own machine, the CLI sign-in is the recommended choice. Third, send one request. You can make it with cURL, with the `ant` CLI, or with a short program built on an Anthropic SDK. When that request comes back, you have asked Claude a question and received its answer.